The Batch API, the Files API (beta), the Skills API (beta), Code Execution and Web Fetch all sit outside Anthropic's Business Associate Agreement (BAA) on Claude Platform, Anthropic's first-party API. On a HIPAA-ready API organization the restriction goes further than missing coverage: these five features are not accessible to HIPAA-ready API users at all.